Omar is reviewing a junior colleague's MCP server for a library catalogue and finds the same catch block pasted into every tool, each one turning a failed catalogue request into an error reply. He wonders whether all that wrapping is needed.

With v2 of the MCP TypeScript SDK it is not. The SDK turns anything a tool handler throws into a result marked `isError: true`, and the text of that result is the error's `message`. Tool handlers can therefore let upstream API errors propagate.

Since the message is what the client receives, its wording matters. In the mcp-builder skill's Node/TypeScript v2 guide, the shared request helper throws an `ApiError` whose message comes from `httpErrorMessage` and says how to recover, for example "Rate limit exceeded. Wait a minute before making more requests." Omar can suggest removing the repeated catch blocks and letting such errors pass through.